**We never picked a service account for our VMs, we just took whatever Compute Engine gave us. Anything to change before hooking them up to the Claude API through federation?**

Yes, if they run as the Compute Engine default service account. Workload Identity Federation (WIF) from Google Cloud to the Claude API lists a user-managed Google service account as a prerequisite, and the Compute Engine default account is explicitly excluded.

Attach a dedicated account to the workload instead, with an address like `inference-worker@my-project.iam.gserviceaccount.com`. Once it is attached, Google issues identity tokens for it automatically through the instance metadata server. Your federation rule, the Anthropic resource that decides which tokens are accepted, then matches that account's `sub` (numeric unique ID) and `email` claims. The user-managed requirement holds equally for Cloud Run, Cloud Functions, App Engine and GKE workloads.